A month after a rollout, an operations director at an engineering consultancy is asked who is using the new AI add-ins and in which programs. A single company-wide total would not tell him whether people favor the spreadsheet tool or the email one, or whether use is steady from day to day.

For Claude for Microsoft 365, the Analytics API gives that level of detail. It breaks out activity along three lines: per user, per app and per day. Because activity is separated by app, the director can compare use of Claude in Excel with use in PowerPoint, Word or Outlook. The per-user and per-day breakdowns show him which people were active and on which days.